Someone who is not even a member of an organization can be blocked from signing in by a change made for logging purposes. It happens when their email address is on a domain that a parent organization requiring SSO has just verified, and they are not set up in its identity provider. The new domain inherits the SSO requirement for the same products. The change in question is domain verification, which the Compliance API Activity Feed needs in order to record account-level activities for members on that domain.